A Linked billing connection has two ends: the customer's Claude organization, and the user profile that represents that customer in the developer's organization. It is created when the customer links to the developer's app, and it underlies customer-paid Claude API requests in this beta feature. Ownership rests with the customer's organization. The individual who approved the app doesn't own it, so the connection stays in place after that person leaves.